Each time the server of a gardening-advice app boots, it runs a block of setup code that defines the app's Claude agent and its environment. That definition is touched perhaps once a release, and checking its current state means adding print statements and redeploying.

Setup like this is control-plane work, which suits the Anthropic CLI, `ant`. The control plane on the Claude API comprises agents, environments, skills, vaults and files. Agents and environments are relatively static, so they are defined, configured and debugged with `ant`, once per deploy or ad hoc, instead of on every task. The typical calls are `ant apply` to sync definitions, the `list`, `retrieve` and `archive` subcommands, and the `--debug` flag. The developer moves the boot-time block out of the server, applies the definitions at deploy time, and uses `retrieve` from a terminal to check the agent.